Changing buckets later isn't a step to take on your own: a move starts with a request to the Anthropic account team. After any workspace begins using a bucket, the storage destination can't be deleted and the link to the organization should be regarded as permanent. Pick carefully at the start, either a new bucket dedicated to this one organization or the bucket that the organization already has. These rules govern customer-owned storage on Google Cloud Storage for the beta Enterprise Frontier Safeguards on Claude Models on Google Cloud (Anthropic managed).